**`StartRawRecording()` (Zoom Meeting SDK for Linux)**

`StartRawRecording()` is a method of the meeting recording controller, and calling it enables raw data access. In the Zoom plugin's Meeting SDK Linux pattern, the bot waits until the `onMeetingStatusChanged` callback reports `MEETING_STATUS_INMEETING`. It then fetches the controller with `GetMeetingRecordingController()` and starts raw recording only when `CanStartRawRecording()` returns `SDKERR_SUCCESS`.

```cpp
// In onMeetingStatusChanged callback
if (status == MEETING_STATUS_INMEETING) {
    auto* record_ctrl = meeting_service->GetMeetingRecordingController();

    if (record_ctrl->CanStartRawRecording() == SDKERR_SUCCESS) {
        record_ctrl->StartRawRecording();
    }
}
```